**Forum thread: "Can I cache my system prompt separately from the chat?"**

**Question.** My recipe bot calls Claude Opus 5.6 through the Messages API. The system prompt changes about once a month, and the conversation changes on every call. Must I pick one prompt caching method?

**Accepted answer.** You can use both in a single request. Prompt caching, which reuses a stored prefix of your prompt, has two switches. Automatic caching is a lone `cache_control` at the top level of the body. Explicit cache breakpoints are `cache_control` markers on individual content blocks. All active Claude models support the two.

Explicit breakpoints are meant for your situation, where sections of the prompt change at different frequencies, and for any case that calls for fine-grained control over what gets cached. Mark the system prompt yourself and leave the conversation to the top-level field:

```json
{
  "model": "claude-opus-5-6",
  "max_tokens": 1024,
  "cache_control": { "type": "ephemeral" },
  "system": [
    {
      "type": "text",
      "text": "You are a helpful assistant.",
      "cache_control": { "type": "ephemeral" }
    }
  ],
  "messages": [{ "role": "user", "content": "What are the key terms?" }]
}
```

Notice that `system` is a list of blocks here, which gives the marker a block to sit on.

**Follow-up.** Should I also mark the final message block, just to be safe?

**Reply.** That gains you nothing and can break the call. If the last block's marker has the same TTL (cache lifetime) as the top-level one, automatic caching becomes a no-op. If the TTLs disagree, you get a 400 error. Also check where you deploy, because Amazon Bedrock (`bedrock-runtime`) has no automatic caching, and only the block markers are usable there.